The Cafeteria connector for Claude, which queries Cafeteria's research on young consumers, requires a Cafeteria account. Sign-in uses OAuth. Every query is scoped server-side, so the restriction is applied on the server, to the tables the user's organization is licensed for. Results depend on two things: the data available to that organization and the filters the user chooses, such as age, gender or US state.